Reading email threads, putting an inbox in order and writing draft replies can all be handed to Claude in the same conversation where the user asks about their mail. There is no need to step out of the chat for these jobs. This way of working is what the Spark plugin, found in the Claude marketplace, provides by connecting Claude to the user's Spark inbox.